Finding out why a tool failed in Claude's beta tool runner depends on the language. In TypeScript, Java, Go, Ruby, C# and PHP, the SDK writes no log entry for the failure, so the tool function must catch and log the exception itself, then return or rethrow it. Only the Python SDK does this for you, sending any unhandled tool exception and its stack trace through the standard `logging` module.